`client.beta.memory_stores.memories` is the Python SDK namespace for managing the files in a Claude Managed Agents memory store directly from the host side. Its calls include `list`, `retrieve`, `create` and `update`, and they serve review workflows, correction of bad memories and out-of-band seeding of a store. Memory stores are in public beta under the `agent-memory-2026-07-22` header, which the SDK sets automatically on these calls. Adding `managed-agents-2026-04-01` as well makes a memory store request return a 400.